Only the port differs: a dental-supply distributor's login page is `https://sso.example.corp/authorize`, while its publicly reachable token service listens on port 8443 of the same host. The developer wants to enter that address for an order-history MCP server reached through an MCP tunnel in Claude Enterprise.

**Tunnel OAuth configuration**, the connector setting that holds the OAuth URLs, doesn't accept it. A public `https://` URL in **Token endpoint** or **Registration endpoint** must be reachable by Claude and share its origin with **Authorization endpoint**, and origin means scheme, host, and port. The only other accepted location is under `tunnel.anthropic.com`. The rule exists because Claude sends the token exchange and the client credentials to these URLs.

The fix is to give the authorization server a route through the tunnel and enter the endpoint on that route's tunnel hostname, such as `https://auth.abc123.tunnel.anthropic.com/oauth/token`.